While writing a helper for a comic-book cataloguing app, a developer gets confused about what to fill in. Some covers come as links from a collector database, others as scans the user just made, and her single "picture" object mixes fields from both cases.

The Claude API's image content block has two distinct `source` shapes. A link needs two fields: `type: "url"` and `url`. Encoded file data needs three: `type: "base64"`, `media_type` (for example `"image/png"`), and `data`, the base64 string. In TypeScript:

```typescript
// cover known by its address
{ type: "image", source: { type: "url", url: "https://example.com/image.png" } }

// cover scanned locally
{ type: "image", source: { type: "base64", media_type: "image/png", data: imageData } }
```

Her helper should build one shape or the other per cover, then add it to the user message's `content` array beside a text block for `client.messages.create`.